**Our users will drop files into a chat box, and Claude will process them with the code execution tool. What should the upload picker allow?**

Base it on the three categories of uploads that the Claude API's code execution tool supports:

| Category | Formats |
| --- | --- |
| Data | CSV, Excel (`.xlsx` or `.xls`), JSON, XML |
| Images | JPEG, PNG, GIF, WebP |
| Text | `.txt`, `.md`, `.py`, `.js` and similar |

Both Excel extensions count, so accept `.xls` alongside `.xlsx`. The text category is open-ended: the four extensions shown are examples, and it takes in source code such as Python and JavaScript files as well as prose. Claude works on the files in a sandboxed container on Anthropic's infrastructure.